**I'm building a progress panel and want to show the call where my agent kicks off a dynamic workflow. Where in the stream is it?**

It isn't there. With dynamic workflows in Claude Managed Agents (beta), the agent writes a workflow and starts a run of it. Your client sees neither that workflow nor the agent's calls that start and manage runs. You follow a run through its events, so build the panel from those.

`workflow_run.created` carries the run's `name`, `description` and declared `phases`. `workflow_run.phase_started` and `workflow_run.phase_ended` mark movement through the phases, and `workflow_run.status_ended` carries the `result`. `workflow_run.phase_started` includes a `workflow_run_phase_id` but no name, so look the id up in `phases` and fall back to displaying the id itself.